**Claude Academy's starting setup for a human-agent team**

Claude Academy's checklist for new human-agent teams, meaning groups in which people and an AI agent work together, opens with a specific starting size: one collaboration space, three to five people and one agent. The group should be small and should share a project that its members will complete together. Claude Academy also notes that teams with high trust work best for initial experimentation.